A developer exports an `org:admin` access token for an IP allowlist script, yet the requests go out with an API key. The cause is an environment where both credentials are present: the Anthropic SDK and the `ant` CLI choose the key in that case. For these beta Claude Admin API calls, the token belongs in `ANTHROPIC_AUTH_TOKEN`, and it is used only after `ANTHROPIC_API_KEY` has been unset.